# Glossary: Terms in an Anthropic Terraform Configuration for Managed Agents

The `anthropics/anthropic` Terraform provider, which is in beta, manages Claude Managed Agents resources in HCL. These terms come up when reading a configuration written for it.

**Type-keyed tool entry.** The provider's way of writing one item in an agent's `tools`. The tool's type is the key, as in `{ agent_toolset_20260401 = {} }`. A Claude API request body can be shaped differently, so pasting one into HCL is not a safe way to define an agent.

**Memory toolset.** The tool entry `{ memory_toolset_20261030 = {} }`. For Claude Managed Agents on Amazon Bedrock, adding it to an agent's `tools` lets that agent use a memory store. It is keyed by type like any other entry.

**Bedrock platform block.** A `provider "anthropic"` block containing `platform = "bedrock"`, `aws_region` and `aws_account_id`, with no `organization_id`. A configuration that uses it is limited to the provider's Amazon Bedrock types.

**Inference profile ID.** The kind of value an agent's model takes on Amazon Bedrock, for example `us.anthropic.claude-sonnet-5-5`.

**Write-only secret.** A feature that needs Terraform 1.11 or later. It is the reason projects using the provider should run at least that Terraform release.

**Lock file.** The file `.terraform.lock.hcl`. A project that uses the Anthropic provider commits it to version control.